**Q: My research agent on the Claude API reads lots of web pages, and much of what lands in context is boilerplate. Is there something built in to trim that?**

There is. The web fetch tool offers dynamic filtering, which keeps the boilerplate of fetched pages out of the context. Text that stays out of the context does not become input tokens, so this is the input-cost lever to reach for when fetched pages are the source of the bulk. It follows the broader idea of progressive disclosure, which means giving the model what the task needs and no more. As with other context reductions, compare cost per completed task and answer quality on your eval before and after, since less context is not automatically a cheaper task.